**Code review question: a teammate queues up tool calls and flushes them on `requires_action`. We just turned on dynamic workflows in Claude Managed Agents. Any risk?**

Yes, change it. Dynamic workflows let the agent start workflow runs, in which many agent threads work in the background. One thread can wait on your client while the others keep working, and the session can stay `running` the whole time. Code that waits for `session.status_idle` leaves that call unanswered.

Delay also has a cost. Once the server has archived the thread, a tool result for one of its calls has no effect, and it can return 400. Handle each `agent.custom_tool_use`, and each call that asks for confirmation, as soon as the event arrives on the stream. This applies to the Claude Managed Agents beta.